Every morning a support operations engineer fixes whatever complaint about the agent arrived last. Hundreds of run logs and reviewer comments have piled up unread, and the overall score barely moves.

Anthropic's forward deployed engineers handle this stage of hillclimbing, their term for iteratively refining an agent's instructions against evals, by clustering first. According to their December 2026 playbook, the team uses Claude Code to parse large numbers of agent trajectories and feedback from subject matter experts (SMEs). This helps identify root causes and report clusters of failure modes, such as stopping before verifying the output or choosing the wrong tool. They typically fix the most common mode first rather than the most recent case. Their reason is that clustering before patching keeps the agent tuned to the end-to-end workflow instead of to individual cases.